**Decision guide: protecting the claude-cookbooks research-agent server**

The `claude_agent_sdk/hosting/` directory in Anthropic's claude-cookbooks repository deploys a research agent through three tiers: local Docker / docker-compose (Tier 1, `docker/`), Modal Sandbox (Tier 2, `modal/`) and pod-per-session on your own Kubernetes cluster (Tier 3, `kubernetes/`). The server has no authentication by default, so access control has to be decided at deployment.

**Is there a gateway or proxy in front of the server?**

*If yes,* it has two jobs. It must authenticate callers, and it must forward only those session_ids that belong to the authenticated caller. A session_id is the identifier in the path `/sessions/{session_id}/messages`. The README's wording is firm: the server "MUST sit behind a gateway/proxy" that does both.

*If no,* set the optional environment variable `AGENT_AUTH_TOKEN`. Tier 2 is the named case, because Modal hands out a public tunnel. Once the variable is set, requests to `/sessions/*` require this header:

```
Authorization: Bearer <token>
```

The `/health` endpoint stays open.

**Does the token make a gateway unnecessary?** It does not. `AGENT_AUTH_TOKEN` "is the minimal stand-in, not a replacement", because it does not scope session_ids to callers. The gateway's second job is therefore left undone when only the token is in place.

**May port 8000 be published directly?** The README's instruction is "Do not expose port 8000 to the internet directly."

For the full narrative of the three tiers, which deploy the agent from `00_The_one_liner_research_agent.ipynb`, work through `07_Hosting_the_agent.ipynb`.